`client.beta.agents` manages Managed Agents agents in the beta namespace of the Anthropic Python SDK. Four methods return a `BetaManagedAgentsAgent`: `create(**params)` (POST /v1/agents), `retrieve(agent_id, **params)` (GET /v1/agents/{agent_id}), `update(agent_id, **params)` (POST /v1/agents/{agent_id}) and `archive(agent_id)` (POST /v1/agents/{agent_id}/archive). `list(**params)` sends GET /v1/agents and returns `SyncPageCursor[BetaManagedAgentsAgent]`.

```python
agent = client.beta.agents.create(**params)
agent = client.beta.agents.retrieve(agent_id)
agent = client.beta.agents.update(agent_id, **params)
agent = client.beta.agents.archive(agent_id)
agents = client.beta.agents.list()
```